Teaching, and a teacher's judgment about AI, is grounded in what that teacher values. For this reason, educators in Claude Academy's AI Fluency for K-12 Educators course spend roughly 5 minutes writing in their own notes before opening any AI conversation. They record who they want students to become, the boldest goal they hold for their classroom, the goals at risk if AI is used carelessly, and one way AI could give back time for higher-impact work. This values step opens the exercise of building a context document, the short reusable text that tells AI about them.